**Q: A turn in my TypeScript Agent SDK app shows its origin as `unclassified`. Does that mean something went wrong with my message?**

A: It doesn't signal an error. In `SDKMessageOrigin`, the type describing a user-role message's provenance, `kind: "unclassified"` is for a message marked as not coming from the user. One example is an `SDKUserMessage` that you send with `isSynthetic: true`, which is how an application passes along text the user didn't write, such as a fetched page. This kind requires Claude Code v2.1.223 or later; since the SDK version tracks the bundled Claude Code version, that means an SDK release with the same patch number or later. Don't set `unclassified` yourself: leave `origin` unset on synthetic messages.